After a property-listing service switched its agent to async tools, approval requests stopped reaching the staff queue. The transcript shows a call waiting for a decision, yet the backend never noticed, because it was written to look for approvals only once the session reported itself idle.

Ordinarily in Claude Managed Agents, a call under the `always_ask` permission policy makes the session emit `session.status_idle` with `stop_reason.type: requires_action` and pause. Async tools change this. With them, only the call that asks for confirmation waits, and `session.status_idle` might not come.

The backend therefore cannot treat the idle event as its signal. It can instead inspect each `agent.tool_use`, `agent.mcp_tool_use` and `agent.custom_tool_use` event and queue those whose `evaluated_permission` is `"ask"`. Staff decisions then go back as confirmations that name the triggering event's `sevt_...` ID:

```json
{ "type": "user.tool_confirmation", "tool_use_id": "sevt_abc123", "result": "allow" }
```